**Archived a Claude Managed Agents session by mistake. Where's the unarchive command?**

There isn't one. Archiving makes a Managed Agents session read-only, and the step is not reversible. The `ant` CLI command that does it is:

```sh
ant beta:sessions archive --session-id "$SID"
```

Because the session is read-only afterward, continuing the work takes a new session. The session object includes `archived_at`, a nullable ISO 8601 timestamp, which you can check by fetching the session:

```sh
ant beta:sessions retrieve --session-id "$SID"
```

Archiving is a separate operation from deleting, which permanently removes the session along with its event history, container and checkpoints.